**Our invoice system is ancient and has no API. Can Claude in Chrome still work with it, and is it limited to one tab?**

Invoice systems are among the things Anthropic names for this case, along with internal tools, legacy portals and admin consoles. The Claude in Chrome extension reaches parts of the web that offer no API because it operates on the tab in front of you, using the logins you already have. It isn't confined to a single tab, either. Drag additional tabs into Claude's tab group and Claude works across all of them. Bear in mind that Anthropic advises against using the extension for financial transactions, and that financial actions wait for you.